**`claude -p` and broken settings files**

`claude -p` shows no dialog when settings are broken. Claude Code skips a broken user, project, or local settings file, or only its broken values, and continues with the rest. The exception is a managed settings document that can't be parsed. With the default `text` output format, stderr lists what didn't load and what was skipped. If a `-p` run ignored a setting, run `claude doctor` from your terminal afterwards to see what it dropped.